All versions of a skill disappear together when Terraform destroys it through the beta Anthropic provider, where a skill is the `anthropic_skill` type. A workspace meets a different end: it is permanently archived, and the API keys belonging to it are ended. That outcome follows from destroying an `anthropic_workspace` resource, so a plan that removes either type needs the user's agreement before it runs.